Cainex's back-test for changes to its medical coding agent is not a string match, because a record can have more than one acceptable coding. Co-founder and CTO Uriah Israel said it combines semantic matching against accepted sets with a judge that asks, "Is this a real error or just a different valid path," and Claude Code adds its own comparisons. The candidate change runs across a golden set (verified question-answer pairs) plus random samples, surfacing regressions before anything ships. The output is a short list of suggested edits, unresolved records and questions. Israel's account appears in Anthropic's "The Claude Code guide for startups" (August 20, 2026).